**Q: How much effort should I put into the `alt` text on an `Image` in my Claude Code mod? I was going to write "chart" and move on.**

Give it more than one word, because for many users it is all they will see. When a mod's `Image` element can't be drawn as a picture, Claude Code shows the `alt` text, dimmed, in its place. That happens in any terminal other than kitty 0.28 or later, Ghostty, and iTerm2 3.5 or later. It also happens inside GNU screen, in every background session, and in a tmux session that misses one of the requirements for drawing inside tmux, among other cases.

Write text that makes sense with no picture beside it. "Three bars of rising height" tells the reader what the image shows, while "chart" doesn't.